# How to control timing and length for a subagent in the TypeScript Claude Agent SDK

A subagent is a separate agent instance that your main agent starts through the Agent tool. These steps govern when its report arrives and how long it runs.

**1. Know the default.** A subagent spawned by the main agent runs in the background. The Agent tool result carries `status: "async_launched"`, and the report comes in a later turn. If Claude's next action depends on the report, Claude waits instead: the call blocks and returns `status: "completed"`.

**2. Ask for a wait when you want one.** Say so in the prompt, for example "run the test-runner agent and wait for it".

**3. Pin an agent to the background.** Set `background` to `true` in its `AgentDefinition`, and it runs as a non-blocking background task when invoked.

**4. Bound the work.** `maxTurns` is the most agentic turns the agent may take before stopping. At the limit, Claude Code hands back the output marked as partial, and you can resume the agent to carry on. The partial marking needs Claude Code v2.1.246 or later.

**5. Lower the auto-compact window if needed.** `autoCompactWindow` takes a token count of `100000` or more and applies when the agent runs as a subagent. It requires TypeScript Agent SDK v0.3.296 or later and is absent from the Python SDK's `AgentDefinition`.

```typescript
import { query } from "@anthropic-ai/claude-agent-sdk";

for await (const message of query({
  prompt: "Use the repo-surveyor agent to map the codebase",
  options: {
    allowedTools: ["Read", "Grep", "Glob", "Agent"],
    agents: {
      "repo-surveyor": {
        description: "Surveys large repositories.",
        prompt: "You summarize a repository's structure.",
        background: true,
        maxTurns: 40,
        autoCompactWindow: 100000
      }
    }
  }
})) {
  if ("result" in message) console.log(message.result);
}
```